**Annotated listing: one turn of a Python loop with background compaction**

This excerpt uses the Anthropic Python SDK, `claude-opus-5-6` and the beta `compact-2026-09-04`. Background compaction asks for a summary of the conversation on a worker thread and swaps it into the history later.

```python
executor = ThreadPoolExecutor(max_workers=1)
pending: Future[BetaMessage] | None = None          # A

for turn, question in enumerate(QUESTIONS, start=1):
    if pending is not None and pending.done():      # B
        swap_in(history, pending.result(), sent)
        pending = None

    # ... append the question, send the turn, append the reply ...

    conversation_tokens = response.usage.input_tokens + response.usage.output_tokens  # C
    if (
        conversation_tokens > COMPACT_AT_TOKENS
        and turn < len(QUESTIONS)
        and pending is None
    ):
        sent = len(history)                         # D
        pending = executor.submit(
            client.beta.messages.create,
            model="claude-opus-5-6",
            max_tokens=16000,
            system=SYSTEM,
            betas=["compact-2026-09-04"],
            messages=history.copy(),                # E
            compaction={"type": "summarize"},
        )
```

**A.** `pending` holds the compaction call that is in flight, or `None` when there is none.

**B.** The completion check comes before the turn's own request. The first request after the block arrives therefore carries the swapped history, so that thinking produced while the summary was being written stays valid. `swap_in` replaces the summarized messages with the returned block, and clearing `pending` allows a later compaction.

**C.** Output tokens are added because the reply is part of the next request. `COMPACT_AT_TOKENS` belongs near the application's real input budget. The final turn is skipped, and `pending is None` is the one test that the regular compaction loop doesn't have.

**D.** The history keeps growing while the call runs, so its length is captured at launch. The swap later removes this many messages from the front.

**E.** The request receives a copy of the list, while the loop goes on appending to the original.